**How to look up a Zoom Meeting SDK macOS interface with the Zoom plugin's reference map**

The partner-built Zoom plugin for Claude, found in the anthropics/knowledge-work-plugins repository, includes a macOS Reference Map among the reference files of its Meeting SDK macOS skill. These steps use that map to find an interface.

1. Pick the Zoom site. The map points to two of them: the Meeting SDK macOS docs at https://developers.zoom.us/docs/meeting-sdk/macos/ and the API reference at https://marketplacefront.zoom.us/sdk/meeting/macos/annotated.html.

2. Place the feature in one of the four surface areas that the map calls notable. Breakout or webinar work belongs with the meeting, audio, video, share, webinar and breakout modules. Raw data work belongs with the raw data helper/delegate interfaces. Avatars are grouped with the AI companion and smart summary related interfaces. The remaining area is the ZoomSDK service/controller interfaces.

3. Enter the API reference through one of the key entry pages that the map lists:

```
annotated.md
classes.md
files.md
hierarchy.md
functions*
globals*
pages.md
```

4. Check whether the interface falls under a drift signal, one of the two signs of change that the map says to watch. According to the map, the controller interfaces and the `globals*` pages grow frequently, and recent versions have added AI Companion and smart-summary-related surfaces. A lookup of a smart summary interface falls under the second of these signals.